An explicit statement that people outside the user's organization will use a Claude Cowork plugin is the only trigger for adding category markers such as `~~chat`. When external distribution merely seems likely, Claude is allowed to mention that the pattern exists. A proactive prompt about it through AskUserQuestion, the skill's means of questioning the user, is ruled out. These limits on `~~` placeholders are set by Anthropic's create-cowork-plugin skill.